**Migrating a Go app from Claude Opus 5 to Claude Opus 5.6. I never set effort, so I assume both run at `high`?**

They don't share a default. Effort is the Claude API setting for cost-quality control, which the Anthropic Go SDK exposes as `Effort` under `OutputConfig`. Claude Opus 5 defaults to `high`, while Claude Opus 5.6, Claude Sonnet 5.6 and Claude Opus 5.5 all default to `medium`.

Because your code leaves effort unset, changing only the model from Opus 5 to `"claude-opus-5-6"` moves the requests from `high` to `medium`. If you want `high` after the migration, set `Effort` explicitly. On Opus 5.6, Sonnet 5.6 and Opus 5.5, thinking is always on, and `Effort` is how you control its depth.